A QA engineer named Ingrid has to test a Claude Code mod, a plugin whose behaviour lives in a hooks module. It reads environment variables, looks up stored entries and waits on timers, and she does not want to hand-write an answer for each of those calls.

The testing kit's `mock`, imported from `claude-code/testing`, answers the world beneath the mod from memory, noun by noun. Each member is a plain function over the test's `on` and registers hooks where the test calls it:

- `mock.env(on, variables)` answers `$.env`.
- `mock.store(on, entries)` answers `$.store`.
- `mock.clock(on)` answers `$.clock`.

For the timers Ingrid uses the mock clock's `advance(ms)`, which resolves every wait the mod asked for through `$.clock.sleep`, `after` or `every` as the clock crosses it.